Designing, building, testing, and improving software were the four kinds of work for which one wireless company was asking Claude to help its teams, Anthropic reported on December 17, 2026. The same company was also modernizing its technology and moving more engineering in-house. It was T-Mobile, whose customer base Anthropic's article put at more than 140 million.